**I'm new to this and assumed you'd work with one AI coding session at a time on a given repo. Is that how Ramp's developers use Claude Code?**

No, Ramp's developers work in parallel. According to Anthropic's customer story on Ramp, the financial operations platform, developers there run multiple Claude Code sessions simultaneously on the same codebase, and each session handles a different task. The story calls this a parallel development workflow and claims two benefits for it: it eliminates wait time, and it significantly increases throughput. Anthropic's account lists it among the ways Ramp's engineers use Claude Code to move faster, alongside test automation, documentation, incident response and ticket-to-code automation.